A secondhand bookstore chain has a hosted agent that reprices stock by signing in to a marketplace account. Its developer is labeling each stored piece of the agent "our key" or "Anthropic's key" after the chain adopted customer-managed encryption keys (CMEK) on Claude Platform.

The agent runs on Claude Managed Agents (beta), and most of its data earns the first label. The customer's key encrypts agent configurations, environments, webhooks, and sessions together with their events. The repricing agent's setup and the record of each run are therefore under the chain's key.

The marketplace login is the exception. Vault credential values, such as OAuth tokens and client secrets, stay encrypted with Anthropic's key. They are also write-only and never come back in API responses.